Scanning a batch of log files may not call for the model that drives a Claude API debugging agent, and a cheaper model could do that part. Swapping the session over to the cheaper model and back is the wrong move, since a change of model partway through a session invalidates the prompt cache. The pattern that avoids this is a subagent: it runs the cheaper model on the log scan while the main loop continues on its original model.